`private_key_jwt` and the client secret are the two ways a confidential client authenticates in signing in with Claude (beta). The first uses a client assertion, a signed JWT that comes from an identity provider such as AWS, Google Cloud, or Kubernetes. The second uses a secret that you create in the Claude Console. Either way, the back end, a server that you run, authenticates the app. Choose the confidential type whenever your app has a back end. Linked billing can be added to this type only.